MCP servers, which give Claude access to external systems through the Model Context Protocol, may carry instructions of their own. These take the form of tool usage hints and prompts for common tasks. Anthropic's December 19, 2025 article on skills and MCP servers notes that this keeps tool-specific knowledge close to the tool, and it identifies such instructions as a place where MCP and skills may overlap. Anthropic's advice is that these instructions should be kept generic by design.